Coaches at a climbing gym chain retry the same Claude prompt several times because the block message reads only "scan:E17". The code means something to the two engineers who wrote the filter, which stops draft competition route plans, and to nobody else.

That message is the `deny_reason` from the chain's AI security server, the HTTPS service that returns allow or deny verdicts for Inference hooks, a feature available only to Claude Enterprise organizations. The blocked user sees this text, so a scanner code that only the team can interpret gives a coach nothing to act on. The text should say what to change, such as which kind of content to remove:

```text
This message includes a draft competition route plan. Remove the plan and send your question again.
```

The wording must fit within 500 characters, because longer text is truncated.